**Questions and answers on starting a Zoom RTMS connection**

These answers follow the RTMS lifecycle guidance in the partner-built Zoom plugin for Claude. RTMS streams Zoom media to an app that connects over WebSockets after a webhook arrives.

*Why might the first connection get kicked out?*
Check how quickly the webhook handler answers. Zoom retries when the HTTP 200 response is delayed, and the retry produces a second connection that displaces the original. Calling `res.status(200).send()` at the top of the handler, before any other work, avoids the delay.

*Where does the signaling address come from?*
It is the webhook's `server_urls` field, a `wss://` address. In `meeting.rtms_started` and `webinar.rtms_started` webhooks it sits in `payload.object` beside `meeting_id`, `meeting_uuid`, `host_id`, `rtms_stream_id` and `signature`. The `account_id` is one level up, on the payload itself.

*What must the signaling handshake contain?*
After opening a WebSocket to `server_urls`, the client sends `msg_type: 1`, `protocol_version: 1`, `meeting_uuid`, `rtms_stream_id`, `signature` and `media_type`.

*Which value goes in `meeting_uuid` when there is no meeting?*
The plugin's code fills that field from `payload.meeting_uuid || payload.session_id`. A Video SDK session therefore places its `session_id` there.

*Why could some webinar participants lack streams?*
Coverage varies by product. In a webinar, panelists have full streams and attendees may not. Meetings and Video SDK sessions cover all participants.